TrueGradient Planning Analysis is a plugin listed in the Claude plugin marketplace. Its listing describes it as five skills that make Claude answer demand, supply and inventory questions from final, approved TrueGradient data only. According to that description, the skills cover forecast lookup with uncertainty intervals, accuracy and bias measurement, forecast-risk ranking, comparison of changes between forecast families, and supply and inventory analysis.